An administrator who wants single sign-on across a company's linked Claude Console and Claude Enterprise organizations configures it in one place for all of them. Certain features behave similarly: turning on the Compliance API a single time covers each linked organization. The place for both is the parent organization, the holder of linked organizations that normally accompanies Claude Enterprise.